`add_tools()` on the Anthropic Python SDK tool runner (`inline-tools-2026-09-15` beta) takes function tools and raw tool definitions, as `tool_runner(tools=...)` does, and sends the whole definition to the model in both cases. Three things are not accepted: a runnable toolset, a raw definition of a toolset the runner has, and a tool named like one of the runner's toolsets. Runnable toolsets, such as a browser or computer toolset, can't be added or removed this way; a runner keeps the ones it was created with.